Wedding planners use a scheduling product that writes minute-by-minute run sheets with `claude-opus-4-8`. A settings panel stays editable during generation, and the backend rebuilds each follow-up request from whatever the panel currently holds. The developer wonders whether that is safe when a run sheet pauses midway.

The product continues paused output with Resumable Messages, a beta turned on with the header `resumption-2026-10-08`. A turn here can consist of several requests, and the feature has rules on which request fields can change between them. Each setting in the panel should be checked against those rules before the backend lets it alter a resuming request.

One point about `messages` is fixed: items from `incomplete_content`, the list showing the unfinished block, are for information only and must not be sent back.

For Amazon Bedrock deployments, AWS GovCloud is excluded, and bedrock-runtime supports InvokeModel only, not Converse.